# Five wrong assumptions about background compaction support

Background compaction is the variant of Messages API compaction in which the summary is requested while the conversation continues, then swapped in later. These beliefs about its availability are mistaken.

**"It is generally available somewhere."** Every platform that offers it does so in beta, and only for select models.

**"A supported model is supported on all platforms."** Support is decided platform by platform. The Claude API lists 18 models; Claude Models on Google Cloud (Google managed) and Microsoft Foundry (hosted on Anthropic) list 17 each; Amazon Bedrock (bedrock-runtime) lists 16; Claude Platform on AWS 14; Amazon Bedrock 11; and Microsoft Foundry (hosted on Azure) 7.

**"A longer list contains every shorter list."** Two cases disprove this. Azure-hosted Foundry has Claude Sonnet 5.6 among its 7 models, yet Amazon Bedrock's 11 leave it out; Amazon Bedrock is the one platform of the seven without Sonnet 5.6. Likewise, Amazon Bedrock carries Claude Mythos 5.1 and Mythos 5, whereas the 14 models of Claude Platform on AWS include no Mythos model.

**"Both Bedrock entries have the same Mythos models."** They share only Claude Mythos 5.1. Mythos 5.2 is on bedrock-runtime but not Amazon Bedrock, and Mythos 5 is the reverse. All three together are found on the Claude API, Google Cloud (Google managed) and Anthropic-hosted Foundry. Azure-hosted Foundry has none.

**"The beta always travels as a header."** The required beta is always `compact-2026-09-04`, and no second one is needed. On Amazon Bedrock (bedrock-runtime), though, the feature is used through the InvokeModel API, and the beta belongs in the request body.